**Porting an agent's status notes across clouds**

An agent that shows Claude Sonnet 5.6's between-tool notes can run on Microsoft Foundry, on Google Cloud (Claude Models managed by Google or by Anthropic), on Amazon Bedrock, on Claude Platform on AWS, or on the Claude API, and the capability is beta on each. One port needs special care: with Bedrock's bedrock-runtime, `thinking-display-updates-2026-08-18` is sent as an entry in the body's `anthropic_beta` array. Zero data retention (ZDR) eligibility applies, subject to restrictions for Covered Models. The feature in question is progress updates.